**Finding out what a slash command does in VS Code**

To see what each slash command does, a person using the new look of the Claude Code VS Code extension could type `/help` as of December 3, 2026. That command opened a dialog in which each command explained its purpose, and `/skills` put skills at the top of the list. Claude Code 2.1.336 delivered this as an improvement to the Slash commands dialog.